A developer on a hotel-booking team wants the guest-message bot to call the Claude API under an identity of its own instead of any employee's. The organization has no such identity for the bot yet, and she isn't sure who sets one up.

What she needs is a service account, the identity that a service account key acts as. On Claude Platform, an organization admin creates a new service account on the Service accounts page in the Claude Console, at `platform.claude.com/keys/service-accounts`. The admin also adds it to the workspace.

Her request to the admin should therefore cover both tasks: create the service account, and add it to the workspace the bot uses. A service account key works in one workspace, or in the workspaces where the service account's role allows API use.